**Q: What does `--audit` check in the ip-legal portfolio skill?**

Running `/ip-legal:portfolio --audit`, from the ip-legal plugin in Anthropic's claude-for-legal repository, produces a broader health check of the IP portfolio than the deadline report does. It covers six areas: deadline hygiene, registration gaps, use-in-commerce questions on trademarks approaching their §8 filing, owner inconsistencies, the expiration horizon, and unwatched marks. The §8 filing is the US Declaration of Use for a registered trademark.

As with the skill's other outputs, any computed deadlines in the audit are reference only, and the skill tells Claude to close by directing verification against the relevant registry before filing or paying.